An agent that only works through mounted files has no use for fetching pages or searching online, and Claude Managed Agents (beta) lets Ruby code turn both abilities off while keeping the built-in toolset. Each tool is named and marked `enabled: false`. Those two hashes form the `configs` array on the `agent_toolset_20260401` entry of `tools`, where `default_config` can set the `auto` permission policy alongside them.

```ruby
toolset = {
  type: "agent_toolset_20260401",
  configs: [{name: "web_fetch", enabled: false}, {name: "web_search", enabled: false}],
  default_config: {permission_policy: {type: "auto"}}
}

agent = client.beta.agents.create(
  name: "File Worker",
  model: :"claude-opus-5-6",
  tools: [toolset]
)
```